Reasoning that shows up partway through a tool loop on Claude Sonnet 5.6 is expected, whichever of two APIs runs the agent. Under Managed Agents it is always on, because that product sets adaptive thinking on the developer's behalf. A Messages API request has it by default, again as a piece of adaptive thinking, the mode in which Claude determines when a result needs more thought. Both products call this behavior interleaved thinking.